Evidence that a Claude Code hook succeeded comes in a few forms. The hook's effect, for instance a reformatted file, confirms that it ran. Text the hook returned in `systemMessage` is visible on the events that display it, and a line reading `Stop hook says` corresponds to the `additionalContext` field of a `Stop` hook. Both kinds of text are found in the transcript view, opened by pressing `Ctrl+O`.